Darius maintains his company's monitoring dashboards, which collect OpenTelemetry events from Claude Code. He wants the dashboards to record the text that Claude sends to people through its messaging tools, and he isn't sure which event to look for.

Claude Code 2.1.332 added an OpenTelemetry `assistant_response` event for text that Claude sends through SendUserMessage or through Cowork's message tool. The event has a condition: it applies when response logging is on. Response logging is turned on with this setting:

```
OTEL_LOG_ASSISTANT_RESPONSES=1
```

The same release also changed the `tool_input` field. Unless response logging is on, `tool_input` shows only the length of text sent through those two tools. Darius therefore enables response logging and then builds his query on `assistant_response` events.